Anthropic's article "How to evaluate new models: four best practices from six teams" closes with a checklist for model evals, drawn from Optiver, Rogo, Deloitte, Walleye Capital, Factory and Box:

- Start from the inputs and standards of the real work.
- Sweep every effort level, set a default, and revisit with each new model.
- Score more than the task pass rate, including latency, cost, and variance.
- Retire tasks and build harder ones as your eval nears saturation.